**Q: I walked the whole trace under `agent.query` for a Claude for Excel turn, and the user's uploaded file has no span. Where is it?**

It sits outside that tree. The Claude for M365 add-in emits one `file.upload` span (SpanKind `CLIENT`) per uploaded file as its own root span, not as a child of `agent.query`, the turn's root span. To match an upload to its turn, correlate by `session.id` and timestamp.

The span is sent with either sign-in. It carries `user.email` only with a Claude account or Claude for Government sign-in. If the task pane closes or reloads during an upload, that span is never ended and is not sent.

Custom OpenTelemetry collectors are available to Claude Enterprise organizations and direct-provider deployments (Bedrock, Vertex AI, Foundry, or an LLM gateway).